**Q: I want three different outputs from the same PDF. Do I need three Claude API calls, and how would I tell the answers apart if I combined them?**

One request can cover all three. The Claude Cookbook's Python PDF notebook, which sets its model to `claude-sonnet-5-5`, sends the PDF with a numbered prompt that gives each task its own XML-style tags, meaning angle-bracket labels that wrap a piece of output:

```python
prompt = """
Please do the following:
1. Summarize the abstract at a kindergarten reading level. (In <kindergarten_abstract> tags.)
2. Write the Methods section as a recipe from the Moosewood Cookbook. (In <moosewood_methods> tags.)
3. Compose a short poem epistolizing the results in the style of Homer. (In <homer_results> tags.)
"""
```

In the notebook's example output, each answer came back inside its matching tags.